Reading the entry point is the preparation step before writing an eval runner, the code that runs a Claude app against each test input. The entry point is the function, endpoint or script that turns user input into the output being measured. Read enough of it to learn five things:

- the model
- the provider it calls (first-party Anthropic API, Claude Platform on AWS, Amazon Bedrock, Vertex AI or Foundry)
- the system prompt
- the tools
- the form of the output: text, JSON, a tool trajectory or a file